Account research, prospecting and any other workflow meant to be scoped to a user's territory share a required first step in the partner-built Common Room plugin, which lives in Anthropic's knowledge-work-plugins repository. Before such work runs, Claude is told to retrieve Common Room's representation of the user who is currently authenticated. The instruction uses the word "always", and it appears in the plugin's guide to the `Me` object.